Step 2 (Protocol Foundation) of the clinical-trial-protocol skill in anthropics/healthcare handles missing inputs with an error. If the required waypoint files, the saved outputs of earlier steps, are not there, Claude displays:

```
Error: Required waypoint files not found.
Cannot draft protocol without previous phase data.
Please run steps in order (Step 0, Step 1, then Step 2).
```

A separate case covers a user who declines the protocol foundation. Step 2 is then left incomplete, no waypoint files are created, and the user can come back to the step later.